A hobbyist game maker has seen a browser puppet show that follows hand movements, and he wants to know whether he may build on it and how much of it a person actually made. The project is Virtual Puppet Theater, by Rene Hangstrup Møller, from the Built with Opus 4.7 Claude Code hackathon. Its source code is on GitHub under MIT licensing, "if anyone wants to take it further," Rene says. He used Claude for concept discussion, planning and code writing, and kept direction, architecture, review and decision-making for himself. Claude Opus 4.7's spatial reasoning, refined through a screenshot-based feedback loop, handles the visual output. The app has no objective beyond open-ended play, and Rene says there are no product plans for it; he built it for learning and fun.